**Thinking context and caching**

Thinking context and caching is the Claude Platform topic that connects thinking to two other parts of the Claude API. On the context side, thinking counts against the context window, and documented rules define how that counting works. On the caching side, certain changes invalidate the prompt cache. A developer who uses thinking has both interactions to account for, since the feature touches the context window and the prompt cache alike.